The SEC Filings Data Extraction Reference is the file `references/sec-filings.md` inside the 3-statement-model skill, which belongs to the model-builder agent plugin in Anthropic's GitHub repository anthropics/financial-services. It explains how to pull public company financials from SEC filings, specifically the 10-K and 10-Q. The file is meant to be consulted only when a model template specifically requires data from those filings. Templates that provide their data directly, or that use other data sources, do not need it.